Commits on a beekeeping-records app keep stalling at the pre-commit stage, even though every Claude call has been rewritten for the `anthropic` Python SDK 1.x. The packaging side of the upgrade is unfinished, and pre-commit hooks may need the new packages installed before they can run.

Four things complete it. The `anthropic` requirement points at 1.x, written in the pin style the project already uses. The lockfile, such as `uv.lock` or `poetry.lock`, is regenerated. The new packages are installed. Finally, the project runs on Python 3.10 or later, the minimum for 1.x; raising the declared floor and the CI matrix is proposed as a separate change for the owner to decide. Before writing the pin, confirm that a 1.x release is published and use the newest one. This checks both ends:

```bash
pip index versions anthropic
python -c "import anthropic, httpx2; print(anthropic.__version__)"
```